**First-week memo: getting into self-hosted Claude Managed Agents and finding the agent's files**

Before running anything, confirm that you have access. Self-hosted Claude Managed Agents is available by request, and the request goes to your Anthropic account team. When you already belong to a Claude Console organization that has access, sign in at https://platform.claude.com and switch to that organization.

The next thing to learn is where an agent's work lands. An agent runs its tools in a sandbox and keeps its files in that sandbox's working directory. Deployments on Kubernetes and Docker Compose use `/workspace` for this. New engineers often look for an endpoint that lists or reads the directory, but no API serves it. The way to move files depends on what runs the sandboxes.

On Kubernetes or Docker Compose you have these routes:

- **Input:** attach Git repositories to the session, or attach files through the Files API.
- **Output:** tell the agent to upload its files or run `git push`, or download the session's outputs through the Files API.

Do not assume that a session and a sandbox are the same thing. On both platforms a session owns a `/workspace` volume that no other session shares, while sandboxes come and go. When the session becomes idle, its sandbox stops. The sandbox that handles the next turn finds the files that the earlier one left, so a report drafted in the morning is still there for a follow-up message after lunch.